An engineer at a freight brokerage has just connected an internal shipment-tracking server to Claude. The one-time credential an Owner gave her for certificate setup is still in her notes, and she is keeping it in case renewals ask for it.

She should have it revoked now. In Claude Enterprise, an MCP tunnel links internal MCP servers to claude.ai. With the **Setup token** certificate option, the stack's setup component uses an Owner's setup token to add a certificate authority (CA) to the tunnel through the tunnel certificate API, which is in beta. Once setup passes and the log ends with `init completed successfully`, neither the running install nor its certificate renewals need that token.

Leaving it active carries a risk: until the setup token is revoked or expires, whoever holds it can add or revoke a CA on the tunnel. An Owner revokes it on the tunnel's page.